The `files-api-2025-04-14` beta header affects how the Claude Files API reports a file's expiry. A request that sends this header gets the expiry value, `ExpiresAt` in C#, back only when the file has an expiry set. The Files API is out of beta, so C# code that works with expiry should call `client.Files` and send no beta header, which needs Anthropic C# SDK 12.41.0 or later. On that path `ExpiresAt` is `null` for a file with no expiry.

```csharp
FileMetadata meta = await client.Files.Upload(new FileUploadParams
{
    File = File.OpenRead("doc.pdf"),
    ExpiresInSeconds = 3600,
});
Console.WriteLine(meta.ExpiresAt);
```